The boot-time matcher check in the Claude apps gateway inspects the `match` block of every managed policy in `gateway.yaml`, along with the `admin_groups` list. A `match` block is the part of a policy that decides which users it applies to. The gateway refuses to start when a `groups` list is empty, when `groups` or `admin_groups` holds an empty entry, or when `email_domain` is empty. In each case the error names the offending field. This check applies from v2.1.232 of the gateway.